**Matching Mantle values to their fields**

An administrator connecting Claude Desktop on 3P (third-party inference) to Amazon Bedrock Mantle first decides how the token is supplied. Entering it directly means setting **Credential kind** to **Static API key** and putting the Mantle bearer token in **AWS bearer token**. Relying on a credential helper, an executable that prints the token to stdout at runtime, means choosing **Helper script** as the kind. A region such as `us-east-1` goes in **AWS region**, while **Bedrock base URL** may stay empty. Together these four are the Mantle connection fields.